Everything is provisioned for a ski resort's snow-report bot: the agent knows Slack's server, a place to run exists, and the login is stored. What remains is the Go handler that starts each morning's run, and its developer wants to know what that request should carry.

In Claude Managed Agents the run is a session, created with the beta call `client.Beta.Sessions.New`. For an agent that uses an MCP server (a URL-based tool provider), four fields of `anthropic.BetaSessionNewParams` can be combined: `Agent` picks the agent, `EnvironmentID` names the environment, `VaultIDs` lists the vaults holding MCP credentials, and `AsyncTools` enables async tools here.

```go
session, err := client.Beta.Sessions.New(ctx, anthropic.BetaSessionNewParams{
    Agent:         anthropic.BetaSessionNewParamsAgentUnion{OfString: anthropic.String(agent.ID)},
    EnvironmentID: environment.ID,
    VaultIDs:      []string{vault.ID},
    AsyncTools: anthropic.BetaManagedAgentsSessionAsyncToolsParamsUnion{
        OfEnabled: &anthropic.BetaManagedAgentsSessionAsyncToolsEnabledParams{},
    },
})
```

The agent must already exist, so the handler reuses its stored ID.